**Token issuer** is a selector that you meet while registering a Microsoft Entra federation issuer for the Claude API, in the **Microsoft Entra** tile of the Claude Console's **Connect workload** wizard. Left untouched, it stays on v1. That default is meant for tenants whose existing app registrations emit v1.0 tokens. When your Azure workload receives v2.0 tokens, switch the selector to **v2.0 (login.microsoftonline.com)**, since the registered issuer URL has to equal the token's `iss` claim exactly.